**Having Claude act as a Google Workspace user through Claude Tag**

*We've added a Google service account key to our Bundle. Whose identity does Claude use, and could it act as one of our employees instead?*

By default Claude acts as the service account itself. To change that, set the optional `subject` field in the `auth` object of the `gcp_service_account_key` credential, using the Claude Tag API (beta, Claude Enterprise only). Its value is the email address of the Google Workspace user that Claude should act as.

There's a prerequisite on Google's side: the service account must have domain-wide delegation before `subject` can be used. A Google Workspace administrator grants that delegation, so arrange it with your administrator first.